The command `/employment-legal:expansion-update` runs the `expansion-update` skill from the employment-legal plugin in Anthropic's claude-for-legal repository, which refreshes the tracker of an in-progress international expansion project. It takes a country name as its argument, in the form `/employment-legal:expansion-update [country name]`. For example:

```
/employment-legal:expansion-update Germany
```

The country can be left off. In that case the skill asks which country is meant if multiple trackers exist.